**Q: Session totals don't fit my spreadsheet. Got per-request costs for different compaction triggers on Claude Haiku 5.5?**

Yes, from Anthropic's October 21, 2026 test of threshold compaction on the Messages API, with prompt caching on and list prices. Counting from the request after the first compaction through the last compaction, a request cost $0.00605 USD with the default 150,000-token trigger, $0.00181 USD with 90,000, and $0.00166 USD with 50,000.

Most of that gap comes from Claude Haiku 5.5's long context prices on prompts over 100,000 tokens. Had every prompt been billed at the prices for prompts up to 100,000 tokens, the default would have cost $0.00206 USD per request, and a 90,000 trigger would have saved 12%.